Nkechi, a backend developer, asks Claude in her team's Slack channel when the release could be scheduled. Claude offers to look at her calendar, but she knows it is out of date this week and would rather skip it. She hesitates, unsure whether saying no shuts the option off for good.

The refusal covers one request. Her calendar is a personal connector in Claude Tag, a tool added to her own claude.ai account, and the prompt that only she can see offers **Allow**, **Allow with review** and **Don't allow**. Choosing **Don't allow** declines this request, and Claude doesn't use her connectors for it.

A later request can prompt her again. Once her calendar is tidy, she can post a new request and choose one of the two allow options when the prompt appears.